**Is a script the only way to see Claude engagement numbers?**

*I was about to write an integration with the Claude Enterprise Analytics API just to glance at adoption before a meeting. Feels like overkill.*

For a quick look, you can skip the code. The Analytics dashboard in claude.ai displays engagement and adoption data directly in the product, at https://claude.ai/analytics/activity.

The Claude Enterprise Analytics API is the programmatic route to engagement and adoption data. It makes sense when software has to fetch the numbers, and it requires an Analytics API key created by your organization's primary owner. Viewing in the product is what the dashboard is for.